Should the switch to another saved login stick, or last for a single call? The Anthropic CLI (`ant`) for the Claude API supports both. To list models once under a different named profile and leave the default alone, run `ant --profile <name> models list` or `ANTHROPIC_PROFILE=<name> ant models list`. To make that profile the default from now on, use `ant profile activate <name>`. If you have forgotten which names are available, look at the existing profiles with `ant profile list`.